**Does trimming a prompt for Claude Opus 5 cost accuracy?**

*We're on Claude Opus 4.8 and about to upgrade. My instinct says removing instructions saves money but makes answers worse.*

Anthropic's support-desk evaluation of that migration found otherwise. With prompts written for Claude Opus 4.8 left as they were, Claude Opus 5 cost more per ticket, and accuracy didn't move.

Anthropic then ran a prompt audit, a check for text written for a different model, over those same prompts. The audited Claude Opus 5 setup came out cheaper than the unaudited one and more accurate too, with a gain outside the noise. To run the same kind of check on your project, use `/claude-api prompt-audit` in Claude Code.